Ravi, a data engineer, keeps pipeline code in one folder and a shared utilities library in a sibling folder. He launched Claude Code so it could reach both:

```bash
claude --add-dir ../shared-config
```

Claude can work with the library's files, yet it ignores the conventions written in that folder's instruction file, and Ravi suspects a bug.

This is the default behavior. The `--add-dir` flag gives Claude access to additional directories outside the main working directory. It does not, by default, load those directories' CLAUDE.md files, the markdown files of persistent instructions Claude Code reads for a project. Access to a directory and loading its instructions are separate things.

If Ravi wants the library's instructions in context too, he opts in by setting the `CLAUDE_CODE_ADDITIONAL_DIRECTORIES_CLAUDE_MD` environment variable alongside `--add-dir`.